**Q: Is the Claude in Cowork a different assistant from the Claude I chat with? I've been treating them like two separate things with a confusingly similar name.**

They are not two assistants. The Claude Help Center states it directly: Claude Cowork and chat are one Claude. Cowork is a way to collaborate with Claude on shared workspaces and long-running tasks, and chat is where you have been conversing with it, but both involve the same Claude. When you move from a chat to work in Cowork, such as organizing tasks with projects or scheduling recurring tasks, you are still working with that one Claude.